To keep older files readable after moving a self-hosted Claude Managed Agents server from a bucket to a different file store, an operator keeps the old bucket and leaves the server's access to it in place. The server can then go on reading from that earlier bucket. Directories behave differently in the preview Files API: files in an earlier directory return a `500` error until the store is changed back.